A `bedrock-runtime` interface VPC endpoint is the option the Claude apps gateway AWS Terraform README (anthropics/claude-code, `examples/gateway/aws/terraform`) gives for keeping Bedrock traffic off the public path. The operator creates the endpoint and points the upstream's `base_url` in the gateway config at it; `../gateway.yaml.example` is the file to consult. The endpoint does not remove the need for internet egress, because the identity provider (IdP) still requires it.